**Audience shows up in both my Claude federation rule and spiffe-helper's config. Can I choose my own string, such as the app's name?**

Use `https://api.anthropic.com` in both places. For an Idira Secure Workload Access (SWA) workload, the Workload Identity Federation rule restricts access to that workload alone through its `match` block: the full SPIFFE ID in `subject_prefix`, and Anthropic's URL in `audience`.

```json
"match": {
  "subject_prefix": "spiffe://prod.example.com/k8s-nodegroup/ns/my-namespace/sa/my-service-account",
  "audience": "https://api.anthropic.com"
}
```

spiffe-helper, which fetches the JWT-SVID token from the SWA Agent, requests the same audience in `helper.conf`:

```text
jwt_svids = [{
    jwt_audience       = "https://api.anthropic.com"
    jwt_svid_file_name = "token"
}]
```